**Q: We wrote our own notification code years ago rather than buying a vendor product. I assume the migration skill in the Knock plugin for Claude only handles moves from tools like Braze or SendGrid?**

That assumption is mistaken: custom notification code is one of the starting points it is meant for. The skill, knock-migrate-to-knock, investigates the existing messaging infrastructure in a codebase and recommends how that infrastructure maps to Knock. Its marketplace description says to use it when migrating from Braze, Courier, Customer.io, Iterable, SendGrid or custom notification code, so a system you built yourselves is covered along with those five named products.